**Q: I'm streaming from the Claude Messages API and some chunks don't seem to have a `text` field. What kinds of incremental updates should my parser expect?**

Expect two kinds. A content block delta is a partial update to one block of the response, and the Claude documentation as of July 2024, as recorded in the evaluation log of the Claude Cookbook guide "Retrieval augmented generation" (July 2, 2024), described two types:

- **Text deltas** carry a `text` field with the next piece of text content.
- **Input JSON deltas** carry a `partial_json` field with the next piece of JSON input.

The chunks that lack `text` are likely input JSON deltas, so read `partial_json` from them. Neither type holds a finished value, because each one is an incremental update to its own content type.